**Recording a surfaced item so it can be dated, ranked and cross-referenced**

To place an item in an investigation's record, its entry separates the event date from the logging date, rates significance as high, medium or background, ties it to issues, and links it to entries it contradicts or corroborates.

```yaml
- entry_id: [auto-increment]
  entry_type: [interview / document / attorney-note / gap]
  date_of_event: "[date the event occurred — not when logged]"
  date_logged: "[ISO datetime]"
  source: "[witness name/role, or document filename/description]"
  source_type: [complainant / respondent / witness / document / attorney-note]
  issues: ["[which investigation issue(s) this entry relates to]"]
  significance: [high / medium / background]
  summary: "[what this entry adds to the record — 2-5 sentences]"
  quote: "[verbatim quote if significant — otherwise empty]"
  contradicts_entry: [entry_id or null]
  corroborates_entry: [entry_id or null]
  credibility_note: ""
  pull_criterion: "[which criterion triggered — for documents]"
  privilege: attorney-work-product
```

This is the format appended to `log.yaml` by the internal-investigation skill in Anthropic's claude-for-legal employment-legal plugin. Its `privilege` value does not itself establish privilege, as the skill cautions.